An agency builds product-description writers for several online shops and keeps one Anthropic workspace per client. Its developer wants a single shared trust entry, valid everywhere, for the job runner that trades cloud tokens for Claude API access. How does each run say which client it is working for?

In Workload Identity Federation that entry is a federation rule, and every token it mints is scoped to one workspace. When the rule is enabled for all workspaces, or for more than one, the exchange request must set `workspace_id` to one of them. Without it the exchange fails. When a rule is enabled for just one workspace, the token is scoped to that workspace.

The developer has each run pass the client's workspace as `workspace_id`, and adds the rule's service account as a member of every client workspace, since the exchange also fails without membership.